Go LSP (gopls), the Claude Code plugin that integrates the official Go language server, has six key features on its marketplace listing. They are jump-to-definition, find references, comprehensive autocompletion, static code analysis, vulnerability checking and modernization suggestions. All six are offered for Go development in Claude Code.